An analyst using a spreadsheet-audit assistant on `claude-opus-5-6` asks, "Which tab are you on?" while a large recalculation runs and Claude is busy reading other sheets. The app attaches the question to the next batch of tool answers, and no reply ever appears in the chat.

The recalculation uses async tools on the Claude Messages API, where a call is answered with `status: "running"` and finished later. Anthropic recommends a short text that tells Claude how to respond to a new user message, and that text belongs at the end of the answer to a `wait` call. When Claude is calling other tools, there is no wait call to answer, the text has no place to go, and Claude's reply often doesn't reach the application.

If the question can wait, the app keeps it until a response calls only `wait` or ends the turn, and sends it then.